A finance analyst remembers that Claude produced a spreadsheet during a conversation last week, and he asks the platform engineer to fetch it. The engineer wonders which path serves a file that the assistant made itself.

Anthropic's Compliance API handles these under `generated-files`:

```
GET /v1/compliance/apps/chats/generated-files/{claude_gen_file_id}
GET /v1/compliance/apps/chats/generated-files/{claude_gen_file_id}/content
```

The first call returns metadata for a file the assistant created via tool use. The second downloads that file's binary content. The identifier is `{claude_gen_file_id}`, which differs from the `{claude_file_id}` placeholder used at `/v1/compliance/apps/chats/files/{claude_file_id}` for files referenced in chat messages. The engineer checks the metadata to confirm that it is the right spreadsheet, then calls the `/content` path and hands the downloaded file to the analyst.